A finance controller at a game studio is uneasy about letting staff keep using Claude beyond what their seats include. Her current safeguard is to ask team leads for weekly estimates by email, which arrive late and are mostly guesses. She wants a ceiling set in advance.

The Claude Team plan includes spend controls, which let an organization set spending caps. She can set a cap for the organization as a whole, matching what the studio has budgeted. Caps can also be set for individual users where available, so she should confirm that per-user caps are offered for her organization before building a policy that depends on them.

Spend controls are among the features that come with Standard seats on the Team plan, so the studio doesn't need Premium seats to get them.